**Getting help with documents, drafts and hard problems**

Someone who wants a report read, a draft edited, a task carried across their tools or a difficult problem thought through can describe the need in ordinary words and attach any documents that give context. If parts of the request are fuzzy, they can invite clarifying questions before any work begins. If the result misses the mark, saying so gets a revised answer. The assistant that works this way is Claude, which Anthropic makes.